"Assertion 'Output is a PDF file' passes 100% in both configurations - may not differentiate skill value" is a sample note about a check that succeeds whether or not the skill is used. The reverse pattern, failing every time in both with_skill and without_skill runs, suggests the check may be broken or beyond capability. Results that swing widely from run to run indicate flakiness in the expectation or non-deterministic behavior. These readings come from the per-assertion step of the benchmark analyzer in Anthropic's skill-creator plugin.